**New to the Compliance API here. When I list chats, what do I actually get for each one?**

Each object in the `data` array of `GET /v1/compliance/apps/chats` holds metadata about one chat:

- `id` is the chat ID, such as `claude_chat_abc123`, and `name` is the chat name.
- `created_at`, `updated_at` and `deleted_at` are timestamps, and `deleted_at` can be null.
- `href` is the URL for viewing the chat in claude.ai.
- `model` is the model selected for the chat, or null.
- `organization_uuid` identifies the organization, and `project_id` (a string or null) identifies the project.
- `tags` maps tag keys to values.
- `user` is the chat's creator, or null.
- `organization_id` is also included but is deprecated.